**Four attributes for selecting which tool results supply URLs**

Four read-only attributes describe which tools' results contribute URLs that an agent's `web_fetch` tool may fetch, in the `anthropic_beta_agents` data source of the Anthropic Terraform provider:

```
all
except
none
only
```

For custom tools, `except` and `only` each carry a `tools` list, while the schema gives `all` and `none` no nested fields. The identical set of four names appears in two places under `web_fetch.url_sources`: `client_tool_results`, for custom tools, and `server_tool_results`, for `web_search` and `web_fetch`.